# Handover memo: administering our Claude OpenTelemetry destinations

You now hold the admin role, which lets you add and change *destinations*, the OTLP endpoints where Claude Platform sends OpenTelemetry spans for Messages API requests and Managed Agents sessions.

**Capacity.** An organization can have 10 destinations. Disabled ones are included in that count, so disabling an unused destination frees no slot. Each destination can have up to 1,000 workspaces selected for it.

**Where the controls are.** Open platform.claude.com/settings/opentelemetry, set the **Workspace** filter to **All**, and click a destination. From its page you can change settings and click **Save**, or click **Disable** or **Enable**. **Delete** is in the **More actions** menu. After a disable or a delete, deliveries stop within about a minute, so a few late requests at the endpoint are normal.

**Moving to another host.** When you change the host in the **OTLP endpoint URL**, type the header values in again. If the destination also has a **Traces endpoint URL**, either give it the same new host or clear the field.

**Your inbox.** Admins can get email for two kinds of event. One kind is configuration: somebody added a destination, or changed where it sends or what it sends. The other is health: deliveries keep failing, or the API has disabled a destination.

**A request to decline.** For an organization on Claude Platform on AWS, a network team may ask for the IP addresses of deliveries to build an allowlist. Those addresses can change. Have the endpoint check a request header instead.